Candidates who declined offers at a courier startup never answered their invitations, and the operations lead wonders why so few places are left for this month's hires. The company's Claude Enterprise (claude.ai) plan draws members from a finite pool of purchased seats.

On such a plan, an invite occupies a seat while it is still `pending`, before anyone accepts. The seat is picked automatically from the lowest tier that has availability, since the Admin API's create-invite endpoint, `POST /v1/organizations/invites`, has no seat or tier parameter.

A seat goes back to the pool in three cases: the invite is withdrawn, the invite expires, or the member is removed later. To free places without waiting for expiry, the developer lists invites with `GET /v1/organizations/invites` and withdraws the stale `pending` ones with `DELETE /v1/organizations/invites/{invite_id}`, using a key with `read:members` and `write:members`.